The same call ID travels under two field names when a Python client replies to a Claude Managed Agents (beta) custom tool call. Approving or denying uses `tool_use_id` in a `user.tool_confirmation`. Returning the tool's output uses `custom_tool_use_id` plus `content` in a `user.custom_tool_result`. In both, the value is `event.id` from `agent.custom_tool_use`. Timing is the other hazard: output that arrives late can be refused, so put the call to `client.beta.sessions.events.send` in a `try` block that handles `anthropic.BadRequestError`.

```python
confirmation = {
    "type": "user.tool_confirmation",
    "tool_use_id": event.id,
    "result": "allow",
}

tool_result = {
    "type": "user.custom_tool_result",
    "custom_tool_use_id": event.id,
    "content": [{"type": "text", "text": result}],
}
```